**Result types: one carries a message, three cost nothing**

Result types in Claude's Message Batches API classify what happened to each Messages request, and every request has one after batch processing has ended. There are four. `succeeded` indicates that the request worked, and the result includes the generated message. `errored`, `canceled` and `expired` cover a failure, a user cancellation before the request was sent to the model, and the batch's 24-hour expiration arriving before it was sent. None of those three is billed.